Complying with an incoming cease-and-desist letter and ignoring it are opposite choices, yet they get the same wrap-up. In both cases the decision is logged in the matter history, the legal hold is issued or confirmed, and the triage record is closed. Claude receives these three instructions from Step 7 ("Hand off") of receive mode in the `/ip-legal:cease-desist` skill, which Anthropic publishes in the ip-legal plugin of its claude-for-legal repository.